**Q: The approval prompts in Claude Code slow me down. Where do I change that, and is there any downside to skipping them?**

Permission behavior in Claude Code can be configured in your settings file. That covers the permission modes (Manual, Accept edits, Plan mode and Auto mode), which set what Claude may do without asking. There is a real downside to skipping permissions, so do it cautiously. If Claude Code has free rein to run commands, a mistake could be harder to catch before it happens. A middle option is Accept edits, where file edits and common filesystem commands like `mkdir`, `mv` and `rm` run unprompted while other commands still need your approval.